# Review comments on a README for an internal Claude admin tool

The tool under review manages two Claude organizations linked under one parent organization: a Claude Console organization, used for building with the Claude API, and a Claude Enterprise organization, used for apps such as claude.ai. Each quoted line comes from the draft README.

> "The Admin API only applies to our Console organization."

Please correct this. Both kinds of organization are served by the Admin API. What changes between them is the set of objects it manages, so the README should list those objects separately for each organization.

> "Console side: the Admin API handles members."

This is true but incomplete. For a Claude Console organization, the Admin API covers members, workspaces and Developer API keys. Add short definitions for new teammates: each request to Claude runs in one workspace, and a Developer API key calls Claude in one workspace or several.

> "Enterprise side: user management needs a different API, to be identified."

There is nothing left to identify. Managing a Claude Enterprise organization's members and groups from code is done with the Admin API. Mention that groups connect members to custom roles and belong to the parent organization.

> "The Compliance API returns the same kinds of data everywhere."

It does not. The Compliance API reads activity records, and in Claude Enterprise it can also read chats and files. Two conditions belong in this paragraph. The Compliance API is turned on once for the parent and then applies to every linked organization. On the Console side, a Console Admin API key can read activity records through it when the key was created after the Compliance API was turned on.

Requesting changes on all four lines.